**Q: My Claude Code install summary says to run `/reload-plugins`. I have to type that myself every time, right?**

Usually not. When the summary reads `Run /reload-plugins to apply.`, the plugin panel closes and Claude Code performs the reload for you.

There is one exception. If reloading would invalidate the prompt cache, Claude Code shows a warning and leaves the plugin pending rather than activating it. You can override that with the force flag:

```text
/reload-plugins --force
```

This activates the plugin anyway, and the cost is one uncached request. So you need to type a command yourself only when you see the warning and want the plugin active regardless.